**The `ip_ranges` field**

`ip_ranges` is the field that lists an organization's allowed address ranges in the response of `GET /v1/organizations/ip_allowlist`, the Claude API's beta Get IP Allowlist endpoint. It is an array of strings. Each string is a range in CIDR notation (an address followed by a slash and a prefix length), and the array is sorted by the text of those strings. This example response value has one IPv4 range and one IPv6 range:

```json
"ip_ranges": [
  "192.0.2.0/24",
  "2001:db8::/48"
]
```